Teams planning to bill customers for Claude usage with Linked billing should expect that the endpoints they call, the parameters they send, and the behavior they observe may shift during the beta. Production suitability isn't assured either. The reason is the status of the service underneath: Linked billing uses Claude Platform OAuth, which Anthropic offers as prerelease software and classifies as a Beta Service.